An architect at a company that runs Model Context Protocol (MCP) servers in production wonders whether the project's leadership will add seats as adoption spreads, and whether organizations like hers are kept in mind. The body in question is the Core Maintainer group, which provides MCP's project-wide technical leadership.

That group is kept small. It does not grow to absorb more work; it delegates to Maintainers (stewards of a named area), WG Leads (who lead working groups) and IG Facilitators (who lead interest groups). Breadth still matters when seats are filled. In evaluating candidates, Core Maintainers consider whether the group reflects the range of MCP adoption, and that explicitly includes enterprise adopters running MCP in production. This is a consideration in the evaluation, and the role itself remains by invitation.